**Q: My users aren't developers, and I don't want to stand up servers or file firewall change requests. What's the low-setup way to get my MCP server into Claude?**

Package it as an MCP Bundle (MCPB), a `.mcpb` zip archive holding your local MCP server and a `manifest.json`. MCPB is the choice over a remote connector when you need a one-click install with a bundled Node.js runtime and no dependencies to manage. Node.js comes with Claude Desktop on macOS and Windows, so users of a Node.js server need no separate runtime.

On your side, MCPB is also the option for avoiding cloud infrastructure, VPN configuration, and firewall rules, since the server runs on each user's machine. Keep in mind that bundles install in Claude Desktop; reaching web and mobile calls for a remote connector.